**Why an MCP session ending was a poor cleanup trigger**

Freeing server state when a session ends only works if the ending lines up with the conversation. In real MCP clients it did not: per-app-launch sessions never close, per-tool-call sessions close constantly, and a page reload or network blip closes others at unrelated moments. A stateless HTTP server sitting behind a load balancer receives no connection-close in the first place. These observations form the answer to the garbage-collection objection in SEP-2567, the Model Context Protocol proposal created 2026-03-11 that removes sessions.